**`read:org` and Members → Read-only for `mcp-publisher`**

The `read:org` scope on a classic GitHub Personal Access Token (PAT) lets the official Model Context Protocol (MCP) Registry, currently in preview, read the publisher's organization role. For a fine-grained PAT, the equivalent is Organization permissions → Members → Read-only. A token used with the `mcp-publisher` CLI tool, in CI or through `mcp-publisher login github --token <YOUR_TOKEN>`, needs the one that matches its type. Without it, the token still publishes to the personal namespace, but organization publishing is silently unavailable.